`send_to_user` can be defined for Claude Fable 5 with the JSON below. Its `input_schema` is an object with one required string property, `message`, which holds the text that the application displays to the user while the agent's task is still in progress.

```json
{
  "name": "send_to_user",
  "description": "Display a message directly to the user. Use this for progress updates, partial results, or content the user must see exactly as written before the task finishes.",
  "input_schema": {
    "type": "object",
    "properties": {
      "message": {
        "type": "string",
        "description": "The content to display to the user."
      }
    },
    "required": ["message"]
  }
}
```

Claude Fable 5 rarely calls the tool unless the system prompt also instructs it to.